A 409 Conflict that the Anthropic TypeScript SDK does not repeat may look surprising, since 409 is on its automatic retry list along with 408, 429, 5xx server errors, connection errors and timeouts. One explanation is a response header that takes precedence over the status code. If the Claude API response says `false` there, the SDK does not retry, and if it says `true`, the SDK follows that too, whatever the status. The header is `x-should-retry`; without it, the status decides.